While adding a spending cap to the agent runs in a chess-training app, a Rust developer gets unresolved import errors. He had placed every type he needed in one `use` line, assuming they all lived together.

The types for starting a Claude Managed Agents session come from two modules in the Rust SDK. The session types `SessionCreateParams`, `BetaManagedAgentsBudget` and `BetaManagedAgentsSessionAsyncToolsParams` sit in the module of their resource, `anthropic::types::beta::sessions`. The money types `BetaCurrency` and `BetaMonetaryAmount` sit one level up, in `anthropic::types::beta`.

```rust
use anthropic::types::beta::sessions::{
    BetaManagedAgentsBudget, BetaManagedAgentsSessionAsyncToolsParams, SessionCreateParams,
};
use anthropic::types::beta::{BetaCurrency, BetaMonetaryAmount};
```

These two statements cover the session parameters, the budget, the async tools setting, the amount and the currency. He then passes the finished parameters to the beta method `client.beta().sessions().create(params)`.